A learning designer at a hotel group has drafted one AI course for all staff, heavy on how to write good instructions for a model. The regional vice presidents skipped it, and she wonders whether they need the same material as everyone else.

According to Anthropic's Enterprise AI Transformation Guide, they do not. Step 3, "Scale impact," says different audiences need "dramatically different learning journeys." Executives don't need to master prompt engineering, the craft of writing prompts for a model. What they need is strategic context, so that they can make sound investment decisions and understand competitive implications.

Managers are a separate audience. The guide places them in "the critical middle ground," where they translate strategy into daily practice. She could therefore split the course, giving vice presidents a track on investment and competition and giving managers one on turning strategy into everyday work.